**Questions and answers: the subagent templates that include Bash**

*Where do these templates come from?*
They appear in `subagent-templates.md`, a reference file of the claude-automation-recommender skill. The skill belongs to the claude-code-setup plugin in Anthropic's claude-plugins-official GitHub repository. The file describes subagents as specialized Claude instances running in parallel, each with a separate context window and tool access, ideal for focused review, analysis or generation work.

*Which templates list the Bash tool?*
Four do: code-reviewer, performance-analyzer, dependency-updater and migration-helper.

*Which of them have Bash but not Write?*
Both code-reviewer and performance-analyzer use Read, Grep, Glob and Bash on the sonnet model. The code-reviewer runs automated quality checks while the developer keeps working, and sonnet is chosen for its balance of quality and speed. It is recommended above 500 files, for frequently changing code, or when a team wants consistent review.

*What does performance-analyzer look for?*
It hunts for N+1 queries, O(n²) algorithms and memory leaks. The skill suggests it on seeing ORM usage or raw SQL, API endpoints or hot paths, user reports of slowness, or nested loops and recursion.

*When is dependency-updater suggested?*
Results from `npm outdated`, warnings from `npm audit`, or significant version gaps such as being a major version behind all qualify. Running on sonnet with Read, Write, Bash and Grep, it updates dependencies incrementally with testing.

*How does migration-helper differ?*
It is the only one of the eight templates set to opus, because complex reasoning is needed. With Read, Write, Grep, Glob and Bash, it plans and executes framework or version migrations incrementally, and it is recommended for very old framework versions, deprecation warnings or planned architectural refactoring.